**Q: I created the CloudWatch log group for Claude apps gateway on ECS. Old logs age out by themselves after a while, right?**

They don't. Retention is a separate call from creating the log group, and without one CloudWatch keeps the logs forever. The worked example for running Claude apps gateway (the private sign-in endpoint for Claude Code) on ECS Fargate sets 90 days on the `/ecs/claude-gateway` group:

```bash
aws logs put-retention-policy --log-group-name /ecs/claude-gateway \
  --retention-in-days 90
```

Align the 90 days with your own audit retention policy. The group receives the gateway's stderr, which holds audit events as well as operational logs, so the number you choose governs how long both are kept there. The example targets customer-managed infrastructure and isn't a supported production deployment.